**We're freezing changes over a release weekend. My idea is to archive our Claude Managed Agents agent on Friday so nobody edits it, then restore it Monday. Good plan?**

No, because Monday's restore step doesn't exist. ArchiveAgent (`POST /v1/agents/{agent_id}/archive`) does make the agent read-only, but there is no unarchive: archived is the agent's terminal state.

The freeze would also block more than edits. Sessions that already exist continue after the archive, but new sessions cannot reference an archived agent, so anything that tries to start a session on it over the weekend, or at any later time, is out of luck. Reserve the call, `client.beta.agents.archive` in the Python and TypeScript SDKs, for an agent that you are retiring for good. Managed Agents is a beta API that uses the `managed-agents-2026-04-01` header.